**Five wrong assumptions about research preview MCP tunnels in claude.ai**

**"The tunnel is about to go dark, so skip the checks."** A research preview MCP tunnel in Claude Enterprise keeps working. There are four checks before migration, covering access, any Tunnels API key, the IP allowlist, and any Beta token.

**"Preview participants have access by default."** Access from the research preview isn't carried forward. The evidence is on the tunnel's page in **Organization settings > Tunnels**, where an organization with access sees a **Beta** badge or a **Beta token**. A page with neither means a request to the Anthropic account team comes first.

**"The IP allowlist has been restricting the old token all along."** It hasn't, because the allowlist doesn't limit where a research preview tunnel's token works. Connect tokens, which have their own section on the page of a tunnel on release 3.0.0 or later, are subject to the allowlist, and an install that uses one needs an entry.

**"An upgrade is a good moment to rotate the Beta token."** For a tunnel on release 3.0.0 or later, rotation cuts off the tunnel clients that rely on that token, so it isn't rotated for an upgrade.

**"An alpha release upgrades like any other version 3 release."** A `3.0.0-alpha` release of the chart differs in its values and its image names. The steps come from the Anthropic account team, and that contact happens before a token is created or an upgrade is started. The tunnel's ID, domain, and connectors survive the upgrade, although long calls can be cut.